**Our service runs the Anthropic Java SDK on Java 8, so I figure the MCP helper code will run there too. Which dependency do I add?**

Java 8 won't be enough for the helpers. The base Anthropic Java SDK supports Java 8, but the client-side MCP helpers, which convert between Model Context Protocol (MCP) types and Claude API types, live in the separate `anthropic-java-mcp` artifact, and it requires Java 17 or later. Add it alongside the base `anthropic-java` dependency. In Gradle:

```kotlin
implementation("com.anthropic:anthropic-java:3.27.0")
implementation("com.anthropic:anthropic-java-mcp:3.27.0")
```

In Maven, declare two dependencies with `groupId` `com.anthropic` and `version` `3.27.0`, one with `artifactId` `anthropic-java` and one with `anthropic-java-mcp`.